Once a month, a community garden's volunteer coder needs a short summary of typed meeting notes, and storing a file that is read a single time feels like extra machinery. The Claude Messages API can take the text inline, with no Files API upload: read the file and embed its contents, along with the instruction, in a `text` content block.

This Python SDK script uses `claude-opus-5-6`:

```python
client = anthropic.Anthropic()

with open("document.txt") as f:
    text_content = f.read()

response = client.messages.create(
    model="claude-opus-5-6",
    max_tokens=1024,
    messages=[
        {
            "role": "user",
            "content": [
                {
                    "type": "text",
                    "text": f"Here's the document content:\n\n{text_content}\n\nPlease summarize this document.",
                }
            ],
        }
    ],
)

for block in response.content:
    if block.type == "text":
        print(block.text)
```

The final loop walks the reply's content blocks and prints only those of type `text`. The same approach carries .docx or .xlsx content after it has been converted to plain text.